Before connecting a crop-pricing MCP server to claude.ai, an agricultural co-op's engineer wants proof that the software he is about to install came from Anthropic's release workflow. For a Claude Enterprise MCP tunnel, cosign 3 or later provides it. `cosign verify` checks each signature and `cosign verify-attestation --type slsaprovenance1` checks provenance. He replaces the placeholders with digests from the MCP tunnel releases page and runs this in bash or zsh:

```bash
(
  set -- \
    --certificate-identity-regexp '^https://github\.com/anthropics/(mcp-gateway|tunnel)/\.github/workflows/publish\.yml@refs/heads/main$' \
    --certificate-oidc-issuer https://token.actions.githubusercontent.com
  for REF in \
    us-docker.pkg.dev/anthropic-public-registry/charts/tunnel@<chart-digest> \
    us-docker.pkg.dev/anthropic-public-registry/images/tunnel-gateway@<gateway-digest> \
    us-docker.pkg.dev/anthropic-public-registry/images/tunnel-client@<client-digest>
  do
    cosign verify "$@" "$REF" > /dev/null &&
      cosign verify-attestation --type slsaprovenance1 "$@" "$REF" > /dev/null &&
      echo "Verified $REF" || exit 1
  done
)
```

The loop covers the Helm chart and both images, and it stops at the first failure. Three `Verified` lines mean the release can be deployed by those digests.